One key, one entire organization: that is the scope when a Claude Enterprise customer supplies its own encryption key to protect data stored at Anthropic. A second key cannot be added alongside the first, so splitting the organization across multiple keys is not possible on this product. The limit belongs to customer-managed encryption keys (CMEK) on Claude Enterprise, where the customer's key wraps, meaning encrypts, Anthropic's data keys.